A build engineer runs jobs inside Docker containers on Linux that have no privileged namespaces, and he wants to sandbox an agent's commands within them. Anthropic Sandbox Runtime (srt) has a mode for this environment, called `enableWeakerNestedSandbox`, which enables srt to work inside Docker without privileged namespaces. The cost is stated in its name. The Linux implementation of srt provides strong filesystem and network isolation, but this option considerably weakens security. It should be used only in cases where additional isolation is otherwise enforced. Before turning it on, the engineer checks whether something other than srt already isolates those jobs. If nothing does, the condition for using `enableWeakerNestedSandbox` is not met and the option should stay off.